Waybill.ge lets Claude users run two kinds of checks alongside its links to a company's own financial systems in Georgia. One is checking companies in the public registry, known as NAPR. The other is checking official NBG exchange rates. As with the rest of this Claude marketplace plugin, users make both requests in plain language.